**Q: Our gateway logs show it refusing the `thinking-binding-controls-2026-08-01` beta, but turns on self-hosted Claude Managed Agents still finish. How is that possible, and must I change something?**

Some refusals never fail the turn. In those cases the server resends the call without the `thinking.block_binding` field and without the beta, which would explain why your turns complete.

The case that calls for a change is turns that actually fail because the inference provider or model gateway refuses the field or the beta. Then turn off `inference.thinking_binding`, the setting that makes the server send both, and restart your servers.

Turning it off has a cost: models that omit thinking text by default lose their earlier reasoning, and nothing reports an error. The setting applies to `anthropic`, `bedrock`, and `gateway` with `format: anthropic-messages`.